People faced with a confident, well-formatted diagnosis accept it without verification by default, according to Anthropic's On-Call Kit, in which Claude writes first-pass incident diagnoses. A team can therefore stop cross-examining those diagnoses, and the kit's `eval/replay.md` says only one number gives early warning of that. The number is the weekly share of diagnoses acted on without a recorded check, which the kit names the rubber-stamp fraction.